# Checklist: before a personal Claude account closes

Anthropic emails a data export when a personal Claude account closes, but that export has gaps. Work through these items while the account is still open.

**Run your own export.** The export emailed at closure may be missing some newer chats, or the messages inside them. Request one yourself beforehand with "Export data" in Settings > Privacy on the web app or Claude Desktop.

**Save every artifact you want to keep.** Data exports list artifacts as links, and opening one requires signing in with an active Claude account that has access to that artifact. Once you delete or close your account, you can't open those links. The closure export contains no copies of your artifacts, and even if it lists them as links, you shouldn't count on the links opening.

**Make each copy from the artifact itself.** Open the artifact, then export or download it if that option is available. The copy may not include the artifact's saved data. A link also won't open when the artifact is no longer available.

**Download the closure export as soon as it arrives.** An ordinary expired download link can be replaced by exporting again, but a link emailed because the account closed can't, since that export can't be repeated. If it has expired or won't open, contact Support soon. After the account's data is deleted, the export can't be sent again. An owner of your organization may need to reach out for you.